**Q: I moved my counter into `$.state`, so I can delete all my redraw calls from my Claude Code mod now, right?**

Only the ones for values that now live in `$.state`. Writing a `$.state` value redraws the sites that read it, but Claude Code can't tell when an ordinary module-level variable changes. Anything still kept in a variable needs an explicit request:

```javascript
$.ui.invalidate('ui.render')
```

The `hello-tabs` example mod, a pane with two tabs and a counter, shows the split. After `count` moves to `$.state`, its **Add one** button needs no redraw call, yet the mod keeps its `redraw` function, which wraps that call, for the tab buttons, because `tab` is still a plain variable.